Sellers on a second-hand camera marketplace chat with an appraisal bot. Most chats begin as text, and partway through the seller attaches a first photo of the lens. On exactly that turn, the long grading guide at the top of the prompt is processed as new input, although not a word of it changed.

This is expected behavior in Claude prompt caching, the feature that reuses a stored prompt prefix. Whether images are present or absent anywhere in the prompt matters: switching either way invalidates the cache, and a new entry must be created. Changing `tool_choice` has the same effect, so forcing a price-lookup tool on only some turns would also cost a cache write.

To keep hits steady, the developer holds `tool_choice` and image usage consistent between calls, along with the thinking configuration and `output_config.effort`.